An operations engineer named Yusuf is building an internal panel showing whether Anthropic has put limits on any of his app's users. His parser crashes because the field he expects is missing from some responses and empty in others.

The field is `enforcement_actions` on the `BetaUserProfile` object, which the Claude API's beta Create User Profile endpoint (`POST /v1/user_profiles`) returns. It is an array of the enforcement actions open on the profile, and each entry has a `type` of `restriction` or `ban`.

An empty array means that no action is open on that profile. A missing field has a different cause: `enforcement_actions` is absent under the `user-profiles-2026-09-04` beta header and earlier ones. Yusuf's code should therefore not read a missing field as a clean record, since it may reflect the beta header version the request used.